**Two "idled" session events and the status group they can be confused with**

Matching on `session.idled` alone does not match `session.status_idled`, because the Claude API beta webhooks define these as distinct values of `data.type`. The second belongs to a group of four session status events covering rescheduled, run started, idled and terminated, all of which identify the session through `session_id`. Their exact names are `session.status_rescheduled`, `session.status_run_started`, `session.status_idled` and `session.status_terminated`.